**Where does the generated Excel file actually end up?**

*So I sent a Skills request, Claude said it built my spreadsheet, and now I'm staring at the response wondering where the .xlsx is. Is it supposed to appear on my disk?*

You fetch it in a separate step. The Claude Cookbook Skills tutorial from October 14, 2025 lays out the beta Claude API workflow in four stages:

1. Claude gets your request with the skill, such as `xlsx`, loaded.
2. Claude runs code execution to build the file.
3. The response carries a `file_id` that identifies the new file.
4. You download the file through the Files API.

Look for the `file_id` in the response, then use the Files API to retrieve it. Downloading requires the `files-api-2025-04-14` beta, which goes in the `betas` parameter.